"Papercuts," in Anthropic's 2026 Agentic Coding Trends Report, are minor issues that improve quality of life when fixed but are typically deprioritized. The report says engineers reported fixing more of them because AI made addressing them feasible. This observation appears under Trend 6, next to Anthropic's internal research on AI-assisted work and the increase in engineers' output volume.